The idle limit on a self-hosted Claude Managed Agents server is the point past which an idle session can lose its `/workspace` volume. Pausing the session's agent doesn't necessarily stop the clock, because idle time can keep counting during the pause. A session that is over the limit can lose the volume soon after the unpause request. An administrator can reset the session's idle time first, just before unpausing.